**All `PASS` lines and exit status 0**

Two signals show that a Claude Code self-hosted runner's network restrictions work: each output line begins with `PASS`, and the exit status is 0. Both must come from the run made with the restrictions in force. A `FAIL` on a kernel setting or on a path meant to be closed sends you back to the corresponding setting, where you remove or alter what allows the request. (`cloud credentials` lines have their own check if a cloud control covers metadata.) This is how `egress-check.sh` judges the runner egress rule for the self-hosted Agent Proxy, in public beta.